**`event: message` and `event: done`**

These are the two event names in the stream sent by the hosted Python Claude Agent SDK server in the "Hosting your agent" cookbook. Every SDK message arrives as `event: message` with a JSON `data:` payload. A system `init` message comes first, assistant messages follow (thinking, tool calls such as `WebSearch`, text), and a result message comes last. `event: done` with an empty `data:` then closes the stream. An abridged outline:

```text
event: message
data: {"subtype": "init", ...}

event: message
data: {"content": [...], ...}

event: message
data: {"subtype": "success", ...}

event: done
data:
```